The dashboard at a vineyard shows a green tick whenever the weekly harvest-forecast agent kicks off, yet the Java developer behind it cannot see what the agent did next or whether it finished.

In Claude Managed Agents (beta), the kick-off and the work are tracked in two places. A scheduled deployment starts sessions on a cron schedule and logs each trigger attempt as a deployment run. When the attempt succeeds, it produces an active session, and the run holds that session's identifier. The field is `session_id` in the API, `sessionId` in Java, `sessionID` in PHP, and `SessionID` in C# and Go.

The vineyard's code should read `sessionId` from the successful run and then follow that session's lifecycle through its session events. Those can be tracked through the event stream or through webhooks.